Docket analysis is one of the capabilities of the Clio plugin for Claude. It covers three activities: reviewing filings in US federal and state cases, building procedural timelines, and seeing how a judge or opposing counsel has handled similar matters. The plugin requires Clio Work, and the features and jurisdictions a user gets depend on their plan.